# Onboarding memo: what to know before you vary Claude's effort mid-chat

Welcome to the assistant team. Our chats mix hard questions with routine ones, so we adjust Claude's effort level as a conversation goes. We do it with per-message effort, a Claude API beta in which a `system` message carries the level for later turns. The request's top-level effort value stays put, which keeps the prompt cache matching.

Check the model first. The beta covers ten model IDs:

- Opus: `claude-opus-5-6`, `claude-opus-5-5`, `claude-opus-5`
- Sonnet: `claude-sonnet-5-6`, `claude-sonnet-5-5`
- Haiku: `claude-haiku-5-5`
- Fable: `claude-fable-5-2`, `claude-fable-5-1`
- Mythos: `claude-mythos-5-2`, `claude-mythos-5-1`

Check the platform next. The beta runs on the Claude API, Amazon Bedrock, Amazon Bedrock (`bedrock-runtime`), Claude Platform on AWS, Claude Models on Google Cloud (Anthropic managed and Google managed) and Microsoft Foundry. The model list differs by platform. Amazon Bedrock, for instance, offers the feature on Claude Fable 5.1, Claude Mythos 5.1 and Claude Opus 5.5.

Sending an effort message to a model outside the list, such as Claude Fable 5, produces a 400 error: `output_config.effort requires a model that supports per-turn effort; this model does not`. On Amazon Bedrock the text is `Extra inputs are not permitted`, and Claude Opus 5 returns it there too.

You may be tempted to edit the top-level value between requests. Beyond the cache risk, that approach is less reliable on Claude Fable 5.1, which tends to stay consistent with replies it wrote earlier at the previous level. Use the `system` message on that model.